A long web page need not be read in full by the model on a self-hosted Claude Managed Agents server. The operator can limit, for all agents on the server, how many tokens of each fetched page the model reads. The setting for this is `web_tools.max_content_tokens`, and adding it also enables `web_search` and `web_fetch`. The operator then applies the change.